Even a workload with no failures puts most of its cost pressure on a few hard tasks, known as the tail. In Anthropic's run of 20 WideSearch problems, the ten cheapest accounted for 10% of spend, while just two accounted for 43%. Avoiding frontier rates on the easy majority while still applying frontier intelligence to the tail is the purpose of Claude Platform's multimodel strategies.